**One benchmark, two experiments: reading the WideSearch results for Claude**

WideSearch appears in Anthropic's "Optimizing for cost and intelligence" guide through two separate experiments, and mixing them up leads to wrong sample sizes. The benchmark, introduced by Wong et al. in 2025 (arXiv:2508.07999), consists of broad web-research tasks whose output, a table with many rows, is graded on how complete and accurate it is.

The larger experiment ran on August 1 to 2, 2026, over 200 problems with 3 runs per configuration. WideSearch is one of four benchmarks, with DeepWideSearch, BrowseComp and GDPval, behind a finding on effort, the setting that trades cost for intelligence: at `low`, Claude Fable 5 scored 1 to 3 points lower and its cost per task fell by a third to a half.

The smaller experiment supplies the cost-concentration chart. It ran on August 3 to 4, 2026, over 20 problems with 3 runs each, which makes 60 runs. The chart includes 59 of them. The remaining run was billed $10.91 USD out of a total of $432.31 USD, but no cost was recorded with its result, so it was left out. Subtracting it leaves $421.40 USD for the other 59 runs.

The smaller experiment also illustrates one of the ways the guide arrives at dollars. Its costs come from per-request billing records. A chart labeled "notional USD" works differently: it takes each request's token counts and prices them at the stated per-token rates, and it does not report invoices. Before comparing dollar amounts from two charts, check whether each was built from billing records or from priced token counts.